Customs brokers at an import firm validate declarations against a long JSON Schema file that covers every cargo type. A developer hopes to reuse it so that Claude can turn shipping paperwork into declarations, and wonders whether the file will be accepted and whether it will slow the screen down.

Claude's structured outputs, which constrain a response to a schema given in `output_config.format`, support standard JSON Schema. That support is subject to the platform's JSON Schema limitations and complexity limits, so the file should be compared against both before it ships.

Speed depends partly on size. The API compiles a JSON output schema before Claude runs, and for a large schema that step can add latency. The developer can time the full declaration schema against a smaller one that holds only the fields a given screen needs, then choose between them.